**What is the PHP name for the HTTP client override?**

*I searched the Anthropic PHP SDK for something named like Python's `http_client` and found nothing. Same question for Go and Java, since those ports are next.*

PHP calls it a transporter, which is why your search missed it. Pass it under `requestOptions` when you create the client:

```php
requestOptions: ['transporter' => $httpClient]
```

Here `$httpClient` is your own HTTP client. The Go SDK uses `option.WithHTTPClient()`, and the Java SDK uses `ClientOptions.builder().httpClient()`. In each of the three languages, you supply the replacement at client creation. Replacing the HTTP client does not bypass middleware: requests still pass through all registered middleware before they reach it.